Skipping the input-size calculation became an option for Claude API developers on September 29, 2025. From that date they could ask for the largest possible number of tokens and leave the size of the input uncomputed. The addition that allowed this was a new stop reason, whose exact value is `model_context_window_exceeded`.